`--session-id` tells `ant beta:sessions archive` which session to archive, and archiving is the remedy when all 10 workers are taken on the development Compose stack of self-hosted Claude Managed Agents. The sign is a hanging tool call while `docker ps --filter label=cma-server.sandbox` lists 10 containers. Press Ctrl+C to leave the chat, archive each session you don't use, and reconnect:

```bash
ant beta:sessions archive --session-id <session-id>
ant beta:sessions connect "$SESSION_ID"
```

The tool call finishes when a worker takes its session.